**Reviewing everything an agent did in a Managed Agents thread**

Reconstructing a subagent's work after the fact in Claude Managed Agents (beta) calls for its thread's full history, which the thread's stream can't supply because it doesn't replay earlier events. Listing does supply it. The Python loop below prints each past event's `type` beside its `processed_at` value, using `client.beta.sessions.threads.events.list` with the IDs of the thread and its session:

```python
for event in client.beta.sessions.threads.events.list(thread.id, session_id=session.id):
    print(f"[{event.type}] {event.processed_at}")
```